**Q: I've been counting every Claude Compliance API local session whose `product_surface` starts with `office_agents` as Microsoft usage. That's right, isn't it?**

No, that prefix also covers Google apps. For Claude for Microsoft 365, `product_surface` is `office_agents/excel`, `office_agents/powerpoint`, `office_agents/word` or `office_agents/outlook`. For the Claude add-ins for Google Docs, Google Sheets and Google Slides, it is `office_agents/google_docs`, `office_agents/google_sheets` or `office_agents/google_slides`.

The bare value `office_agents` means that the session ran in Claude for Microsoft 365 or in one of the Google add-ins and the app was not identified. That value alone cannot be assigned to either vendor, so match on the full string and give `office_agents` its own count.